Priya leads a backend team and wants Claude working in the team's Slack channel with access to their codebase. She isn't sure who in the company has to set that up or what to ask for.

The product is Claude Tag, a way for teams to work with Claude inside Slack, in beta on the Team and Enterprise plans. Setup belongs to a Primary Owner or Owner of the organization. That person does two things: grants Claude access to selected Slack channels, and connects Claude to the tools, data and codebases they choose.

Priya's request should therefore go to a Primary Owner or Owner, and it helps to name the channel and the codebase, tools and data her team has in mind. Once setup is done, members tag @Claude in the channel to delegate tasks while they focus on other work.